**Anthropic's SDK message thread helper after its first response**

Anthropic's SDK message thread helper drives a message thread, the beta Messages API feature that stores a conversation on the server so later requests carry only new messages. Once the thread has a response, the helper refuses any turn that changes `system` or `tools`. New values require a new thread, reached in one of two ways: start one from the helper's `params`, or call `fork` and then `update` the fork before its first turn. Both send the whole conversation in a new create request, which can return a 400 over existing thinking blocks on models such as Claude Opus 5.6.